An engineer at a property management firm wants to speed up an agent that drafts tenant notices on Claude Opus 5.5. She plans to compare several settings and needs a reference point, but she doesn't know which effort level counts as normal for that model.

Medium is the default effort level for Claude Opus 5.5. Effort is one of the Claude API's latency levers and can be tuned per request or per turn. The Claude Cookbook's latency optimization guide uses Opus 5.5 at medium effort, with no latency levers applied, as its baseline configuration, and later changes have to beat that baseline's waits while holding accuracy.

She can follow the same plan: run her eval on Opus 5.5 at medium, record accuracy, waits, and cost per task, and label that row as the baseline for every later comparison.